**Bucket name conflicts: CloudFormation and Terraform compared**

A bucket name conflict during customer-owned storage setup for Enterprise Frontier Safeguards (EFS, in beta) is fixed with a new storage destination, the bucket connection that you create in the Claude Console.

- **CloudFormation:** Delete the failed stack and the storage destination, then connect a new one with another bucket name.
- **Terraform:** If another AWS account has the name, nothing is created and applying again doesn't help. Delete the storage destination, connect a new one with another name, and apply with the commands that the **Connect storage** dialog gives you for it.